**I'm new to this and want to look into who owns a company and how it's tied to other businesses. Which tools in Dun & Bradstreet's D&B Risk Analytics plugin for Claude have names that point that way?**

Four tool names in the Claude marketplace listing for D&B Risk Analytics refer to ownership and business relationships. `RAUltimateBeneficialOwnerTool` and `RAControlAndOwnershipTool` both carry ownership in their names. `RACorporateLinkageTool` is named for corporate linkage, and `RACounterpartiesTool` for counterparties. All four are among the plugin's 24 tools. Dun & Bradstreet describes the plugin as a whole as using relationship-aware business context from the D&B Commercial Graph™.